The Console Billing page (`platform.claude.com/spending/billing`) shows plan-included API credits under **Promotional credits**, along with their amount and expiry date, once a Claude Console organization has been linked to a Claude Max, Ultra, or Team plan. On the claude.ai side, subscribers who aren't eligible don't see API credits in their settings page. Anyone who believes they should be eligible but sees nothing should contact support.